**I figured my `spawn-runner` hook could simply launch the runner right there on the orchestrator box and skip our scheduler. Where would sessions actually run?**

They would run on the orchestrator host. In a Claude Code self-hosted environment (public beta on Team and Enterprise plans), the runner is the process that executes cloud sessions, and the `spawn-runner` hook is what the orchestrator calls to get one started on demand. If the hook starts the runner itself, that runner's sessions execute on the same machine as the orchestrator, and that machine holds the environment secret. Take that into account before choosing this layout. A hook that also waits for such a runner gets stopped, along with the runner, when `--hook-timeout` (60 seconds by default) ends.